A policy researcher notices that Claude opens some links at once and asks about others, and that an overnight scheduled run skipped a page.

Her administrator set up Claude Desktop on third-party (3P), 20.3155.0 or later, with the entry for public web pages, `{ "host": "*", "tools": ["WebFetch"] }`, in `allowedEgressHosts`. Web Fetch in the Claude tab then opens a page without asking if she gave its address, Web Search found it, or a page Claude already read on the same site links to it. A page whose host another list entry names opens without a question in every mode.

For other pages, the permission mode decides. In Auto mode the safety classifier decides, usually without a question. In Skip all approvals, Claude opens the page without asking. In any other mode Claude asks first, and an unattended scheduled run goes on without the page.